**My reporting script runs on a schedule and doesn't keep a live connection to the session. Can it still see what the grader did in Claude Managed Agents, or is that streaming only?**

It can. Outcome evaluation events belong to the session's standard event stream, the one that also delivers the usual `agent.*` and `session.*` events, and the SDK gives you two ways to read it: `sessions.events.stream` and `sessions.events.list`. Your scheduled script can call `sessions.events.list` and pick out `span.outcome_evaluation_start`, `span.outcome_evaluation_ongoing` and `span.outcome_evaluation_end` from among the other events. These report on the grader, which scores the agent's work against the rubric you sent in `user.define_outcome`.

Managed Agents is in beta. The SDK sets the `managed-agents-2026-04-01` header automatically on `client.beta.sessions.*` calls, and outcomes need no additional header.